**Why a plugin's data folder has no `@` in its name**

A folder called `my-plugin-my-marketplace` under `~/.claude/plugins/data/` belongs to the Claude Code plugin identified as `my-plugin@my-marketplace`. The `@` became a hyphen because only letters, digits, underscores and hyphens are kept as they are, and Claude Code turns any other character into `-`. The resulting string is the `<id>` in `~/.claude/plugins/data/<id>/`, the path behind `${CLAUDE_PLUGIN_DATA}`.

```text
my-plugin@my-marketplace  ->  my-plugin-my-marketplace
```